**Customer-managed encryption keys: the unit each Claude product protects**

Customer-managed encryption keys (CMEK) bind to a different unit depending on the Claude product. On Claude Platform, the unit is the workspace: an Organization Admin picks one workspace in the Claude Console and attaches the key there. On Claude Enterprise, the unit is the organization itself, so CMEK covers the entire organization, and only one key can be added. Both kinds of binding are permanent, with no option to remove or replace the key afterward.